`org_security_control_attestation_updated` is the activity type of Security posture activities in Anthropic's Compliance API Activity Feed. Passing it as the value of `activity_types[]` on `GET https://api.anthropic.com/v1/compliance/activities` limits the response to those activities. Two further parameters shape the read: `created_at.gte` gives the earliest `created_at` to include, and `order=asc` puts the oldest activities at the front.

```text
GET /v1/compliance/activities
  activity_types[]=org_security_control_attestation_updated
  created_at.gte=2026-10-20T00:00:00Z
  order=asc
```